**Q: I run a few portfolios in PropertyMe and I'm just getting started with Claude. Is there an official way to link the two?**

Yes. The Claude marketplace lists a plugin called PropertyMe, and it carries the "Anthropic verified" label. Its job is to connect PropertyMe to Claude. According to the plugin's listing, that connection lets users access deeper insights and get more from their portfolios. Those benefits are the listing's own claim about the plugin. The listing also names the kinds of data that get connected, among them properties, jobs, tasks, inspections and contacts. The marketplace page for the plugin is https://claude.com/marketplace/plugins/propertyme.